**Which header can be left off a default settings update**

A request that updates default Claude Code managed settings may omit the version header but never the beta header. Without `anthropic-beta: ce-claude-code-managed-settings-2026-10-06`, the Claude API endpoint `POST /v1/organizations/claude_code/managed_settings/rbac_group_default` responds with `404`. The optional one is `anthropic-version`, a string whose value in the sample call is `2026-10-21`. Only Claude Enterprise organizations can use the Claude Code Managed Settings API beta.

```
anthropic-beta: ce-claude-code-managed-settings-2026-10-06
anthropic-version: 2026-10-21
```